The build machines at a drone-mapping firm run tests offline, which makes its developer curious about the conditions behind Anthropic's Claude Fable 5.2 coding scores. Those SWE-bench Pro runs were graded in containers without network access. On 15 of the 478 problems used for the Claude Opus 5.5 comparisons, the reference solution itself fails in that setting, so every comparison involving Claude Fable 5.2 is counted over the remaining 463.

Matching the problem list did not match the grading. The Claude Fable 5.1 and Claude Opus 5.5 figures placed next to Claude Fable 5.2 were graded with network access; for Claude Opus 5.5 they are the same runs recounted over 463 problems.

When choosing among these models, the developer can use the comparison as a guide and then run each candidate on the firm's tasks, graded by the same offline test setup.